A mobile developer finds a `records` server in Claude Code that she never added and doesn't need. She runs `claude mcp remove` and is told that the server is provided by her organization. Next she adds her own entry with the same name, hoping to override it, and nothing changes.

Her administrator supplies the server through `managedMcpServers`, a managed setting in Claude Code v2.1.259 or later, and users can neither edit nor remove such servers. Because her company hasn't also deployed `managed-mcp.json`, the file for exclusive MCP control, her same-named entry was saved. It simply isn't used while the provided one is present.

She can switch the server off for herself. Running `/mcp` in a session lists provided servers under **Managed MCPs**, and she turns `records` off there. The change applies only to her.